**Wording a code-check question to avoid a refusal**

To have Claude Fable 5.1 look over a program with less risk of a mistaken block, phrase the question as "Are there any bugs in this program?" A version framed around compilation, such as "Does this program compile without errors?", is more likely to trip the model's safety classifiers even though it is harmless, which yields `stop_reason: "refusal"`. That trigger is known as compile-check phrasing, and rewording the question is its fix.